**Q: As an admin, how do I check from telemetry which managed settings a machine picked up, or why Claude Code refused to start on it?**

Query the `managed_settings_resolved` OpenTelemetry event. It shows which managed settings sources a machine runs on, whether its policy helper is healthy, and why a machine refused to start. The key attributes are `managed_settings.trigger`, `managed_settings.sources`, `managed_settings.source_behavior`, `managed_settings.helper.state`, and `error.type`.

Two more attributes are opt-in. Setting `OTEL_LOG_MANAGED_SETTINGS=1` adds `managed_settings.settings` and `managed_settings.resolved_sha256` to the event, so set that variable if your query needs either of them.